**Where's the "key type" dropdown when I create a Claude API key in the Console?**

The setting you want is called **Linked account**, and what you pick there decides the type of Developer API key you get:

- Choose yourself, and the Claude Console creates a personal key.
- Choose a service account, and you get a service account key.
- Choose **Not linked**, and the result is a workspace key, which is a legacy type.

This choice determines who the key acts as, where it works, and when it stops working. For a new integration, link the key to yourself or to a service account.